Picture a long session with a Claude-based assistant in which most user requests are simple and a few are hard. Testing shows that the lower effort level handles some tasks well and fails others, a mixed curve. The goal is to raise thinking depth for the demanding turns alone and keep the cached prefix intact while doing so. The Claude API's means of achieving this is per-message effort, usable only where it is accepted and to be validated on the eval.